A logistics team type-checks its Ruby shipment assistant with Sorbet. Its signatures say that a method accepts either a message object or a hash. On upgrading, the type check reports a missing constant and rejects message objects that used to pass.

Version 2 of the Claude API Ruby SDK (API version `2026-10-21`) splits messages into one class per role: `UserMessageParam`, `AssistantMessageParam` and `SystemMessageParam`. For Sorbet users, `MessageParam::OrHash` is gone, and `Anthropic::MessageParam` used as a type no longer accepts an instance.

Signatures that take any message object should use `Anthropic::MessageParam::Variants`, which stands for the three classes. Each of those classes has an `OrHash` of its own, so a method that accepts a user message or its hash can name `Anthropic::UserMessageParam::OrHash`. Beta code uses `BetaMessageParam::Variants`.